A platform engineer at a university has been writing one-off glue code each time a colleague wants Claude connected to another internal system, and he wants to learn an open standard for the job. That standard is the Model Context Protocol (MCP), and the Claude Academy course "Claude with Google Cloud's Vertex AI" has a module on it. The lessons start with Introducing MCP, MCP clients and Project setup. He then studies Defining tools with MCP, The server inspector and Implementing a client. Next come Defining resources, Accessing resources, Defining prompts and Prompts in the client. An MCP review lesson and a quiz on Model Context Protocol complete the module, which follows Features of Claude in the course.